Omar is writing a server that gives AI applications warehouse data. He has added a table that remembers which version and features each caller announced in its first message.

A Model Context Protocol (MCP) server doesn't need that table. MCP (protocol version `2026-07-28`) is stateless: each request holds everything required to process it, and servers infer nothing from earlier requests. The protocol version and the capabilities relevant to the request (supported features and operations) travel in the request's `_meta` field. Clients should identify themselves there too, unless configured not to. A request's `params` can carry:

```json
"_meta": {
  "io.modelcontextprotocol/protocolVersion": "2026-07-28",
  "io.modelcontextprotocol/clientInfo": {
    "name": "example-client",
    "version": "1.0.0"
  },
  "io.modelcontextprotocol/clientCapabilities": {
    "elicitation": {}
  }
}
```

Omar drops the table and reads `_meta` on every request. Because client identification can be switched off, he doesn't assume it is present.